A developer is building a release assistant that runs long test suites in the background while Claude keeps talking. Whenever a request fails halfway, the background jobs keep going and the stored conversation still shows them as unfinished.

With async tools on the Claude Messages API, a slow tool call is first answered with a running result and finished later with a late result, so a loop that stops abruptly needs a cleanup step. Anthropic's async tool loop tutorial wraps the Python loop like this:

```python
try:
    run_loop()
finally:
    end_running_calls()
```

Here `run_loop()` sends the requests and `end_running_calls()` is the program's own cleanup function. The `finally` block runs even after a failed request or an error during a wait. Cleanup adds to `messages` the final results that the loop never sent, stops the work of each running call, and ends each such call with a `failed` result.